An administrator limiting the permission modes offered in Claude Desktop's Code tab has three managed settings to work with. To stop users from turning on Bypass permissions mode, the value `"disable"` goes in `permissions.disableBypassPermissionsMode`. To make Auto mode unavailable in the mode selector, the same value goes in `disableAutoMode`, at the top level or nested as below. To tune organization-wide what Auto mode's classifier trusts and blocks, the key is `autoMode`.

```json
{
  "permissions": { "disableAutoMode": "disable" }
}
```